**The `ce-plugins-2026-09-01` beta header**

`anthropic-beta: ce-plugins-2026-09-01` is a header that the Claude API's Update Plugin Marketplace endpoint accepts without requiring it. Leaving it out has one consequence: the request must then send the `anthropic-version` header. The endpoint, `POST /v1/organizations/plugin_marketplaces/{marketplace_id}`, sets a marketplace's default installation setting. It belongs to the Plugins API, which only Claude Enterprise organizations can use, and not Claude Platform (Claude Console) organizations or ones with HIPAA readiness enabled.

```bash
-H 'anthropic-beta: ce-plugins-2026-09-01'
```